A developer at a regional bank is asked to put a company-run policy check in front of employee conversations with Claude, so that a homegrown rules engine decides which requests go through. Inference hooks fit this need, and they are available only to Claude Enterprise organizations.

The integration is called an AI security server. It is an HTTPS service that the bank builds and Anthropic calls. For each governed request, Anthropic sends the server a signed `POST` carrying the conversation transcript, and the server responds with a verdict, either allow or deny. The direction of the call shapes the design: the developer writes a listener that receives traffic and wraps the existing rules engine in it. An administrator then turns Inference hooks on and points them at the server's URL.